Grace, a startup founder, asks her agent for an incident report, sees the reply finish, and finds no file yet. She is on Part 4 of Anthropic's "Ship Your First Managed Agent" workshop, which adds file output in the form of a postmortem PDF.

A short wait is normal. According to the workshop's `AGENTS.md`, files that a Claude Managed Agents agent writes under `/mnt/session/outputs/` appear a few seconds after the turn ends. They are listed with this call, scoped to the session's ID:

```python
files.list(scope_id=session_id)
```

Two conditions apply. The agent has to write the file under `/mnt/session/outputs/`, and the turn has to be over. If Grace looks the moment the reply ends and sees nothing, she can list the files again a few seconds later.